Smart reports, which show what a team gets done with Claude and what it costs, are generally available for Claude Enterprise, but three setups are excluded. When Anthropic announced general availability in the Claude changelog, it said the reports weren't currently available with customer-managed encryption keys, with a HIPAA configuration, or with a hybrid deployment.